Lena consults for a design agency and is preparing to meet a privately held retailer. Her brief has no part summarizing what management said to investors, and she wonders whether something failed.

The gap is expected. In the Sales / Business Development tear sheet of the partner-built S&P Global plugin (GitHub repository anthropics/financial-services), the section called Strategic Priorities & Management Commentary is built from the company's most recent earnings call. Earnings call data often isn't available, which the skill's reference file notes is common for private companies.

When that happens, the reference has Claude replace the section with one titled "Recent Developments". It pulls from whatever news or announcements the tools return. Lena should look for that heading in place of the strategic priorities and read it for what the retailer has recently done or announced.